Priya is building a telehealth kiosk on Ubuntu. Her video calls arrive as brightness and color planes, and her hand-written loop for turning them into ordinary pixels feels sluggish. She wants a faster way that doesn't add much complexity.

The Zoom plugin in Anthropic's knowledge-work-plugins repository has a Video SDK Linux guide, `raw-data-vs-canvas.md`, that recommends libyuv as the optimized way to convert YUV420 frames to RGB. YUV420 (I420) is the format Zoom's raw video arrives in, with separate Y, U and V planes, while most UI frameworks expect RGB or RGBA. The guide's performance table rates manual CPU conversion as slowest and libyuv (SIMD) as fast, and calls both simple.

Priya installs the development package:

```bash
sudo apt install -y libyuv-dev
```

Then she includes the header in her conversion code:

```cpp
#include <libyuv/convert.h>
```